Kenji, a junior developer at a museum, is adding live curator talks to the exhibitions page. His codebase uses async functions throughout, and he wants to know what to import and whether the meeting calls fit that style.

They do, if he uses Component View, the embeddable and Promise-based option of the Zoom Meeting SDK for Web. The `zoom-meeting-sdk-web` skill in the partner-built Zoom plugin shows the import and the client creation:

```ts
import ZoomMtgEmbedded from '@zoom/meetingsdk/embedded';

const client = ZoomMtgEmbedded.createClient();
```

`ZoomMtgEmbedded.createClient()` returns the client instance that the rest of the code works with. Because Component View is built on Promises, both `client.init()` and `client.join()` can be awaited. The skill's example does exactly that inside an async function: it calls `await client.init(...)` first and `await client.join(...)` after it.